A value written on a user under an unsupported attribute name never arrives in the Claude Office add-in, because Anthropic's Entra app issues `extn.*` ID-token claims for exactly eight keys. For different Bedrock roles by team, the keys are `aws_role_arn` and `aws_region`. Separate GCP projects use `gcp_project_id`, and a data-residency override uses `gcp_region`. A per-team OAuth client, an uncommon case, takes `google_client_id` with `google_client_secret`. Sending teams to different gateways is done with `gateway_url`, and rotating a per-user API key is done with `gateway_token`.